**Keeping or overriding a session's permission mode when you return to it**

To pick up a Claude Code conversation in the permission mode it last had, resume it directly from the terminal and leave out `-p`. That means `claude --continue`, `claude --resume <session-id>`, or `claude --resume <name>` with a name that identifies exactly one session. Special rules apply if the session ended in `bypassPermissions`, `plan`, `auto` or Manual mode, so the earlier mode doesn't always return for those four.

When you want a different mode, add `--permission-mode` or `--dangerously-skip-permissions` to the command, and the flag wins over the stored mode. A background session that is still running is a separate case and keeps its current mode.